# Study questions: how far does a Claude Code setting reach?

Claude Code reads settings from several places, among them `~/.claude/settings.json`, a project's `.claude/settings.json`, `.claude/settings.local.json`, managed settings and the `--settings` option. Each answer below describes a change in version 2.1.361 (January 6, 2027).

**Can one project shorten how long every project's sessions are kept?**
Not after this release. A shorter `cleanupPeriodDays` in a project's settings stopped affecting the sessions of other projects. Shortening the period for all projects requires setting it in `~/.claude/settings.json`.

**Can a `PermissionRequest` hook answer any permission question?**
No. These hooks were restricted to answering for ask rules and `PreToolUse` hooks that come from their own settings level or below. In other cases the user gets the question, or `claude -p` refuses.

**A repository shares a value for `crossSessionInbound` or `isolatePeerMachines`. Is it final?**
It is not. Managed settings and `--settings` were changed to override it, and `.claude/settings.local.json` can set it aside.

**Does a `--worktree` session lose the rules in an untracked `.claude/settings.json`?**
The release made such sessions keep that file's `permissions.deny` rules and most of its `permissions.ask` rules, whether the file is untracked or git-ignored.

**Do rules set for a single session survive a resume?**
Yes, for deny and ask rules. Resumed sessions were changed to keep them.